**Q: I was trimming the triggers in the Claude Security pull request workflow, and a colleague said `ready_for_review` has to stay. True?**

Your colleague is right. Draft pull requests pass the Claude Security plugin's check with no scan, so a draft must be scanned when it is marked ready. The sample workflow, saved as `.github/workflows/claude-security.yml`, uses these triggers and permissions:

```yaml
on:
  pull_request:
    types: [opened, synchronize, reopened, ready_for_review, edited]

permissions:
  actions: read
  contents: read
  pull-requests: write
```

With these five types, a scan starts when a pull request opens, gets commits, leaves draft or changes its base branch.